**FAQ: interpreting Claude Code access messages across surfaces**

**Why does my "disabled API key authentication" message differ from a coworker's?**
The hint following the `·` reflects the origin of the key. It may read `Run /login to sign in with your claude.ai account`, `Unset ANTHROPIC_API_KEY to use your claude.ai account instead`, `Unset ANTHROPIC_API_KEY and run /login to sign in with your claude.ai account`, `Unset the apiKeyHelper setting and run /login to sign in with your claude.ai account`, or `Sign in again with your claude.ai account`.

**I'm in Cowork or the Code tab. What do I do?**
Sessions run by the Claude Desktop app show `Your organization has disabled API key authentication · Sign in again with your claude.ai account`. Sign in again from the app.

**What is `oauth_org_not_allowed`?**
It is the error code that the Claude Agent SDK and `-p` non-interactive mode use when your organization has disabled Claude subscription access for Claude Code.

**Is "Routines are off for your organization" different from "Scheduled tasks are off for your organization"?**
No. Both mean cloud scheduled tasks are off, so creating or running them is blocked, and local settings, environment variables and CLI flags can't enable them. Ask your Team or Enterprise Owner about the **Scheduled tasks** toggle at **Organization settings > Capabilities > Remote sessions** (claude.ai/admin-settings/capabilities).

**Which setups make Remote Control unavailable?**
Any of four: a `CLAUDE_CODE_USE_*` provider variable (`CLAUDE_CODE_USE_BEDROCK` for Amazon Bedrock or `CLAUDE_CODE_USE_VERTEX` for Google Cloud's Agent Platform, for instance), `ANTHROPIC_BASE_URL` aimed away from `api.anthropic.com`, `ANTHROPIC_UNIX_SOCKET` routing requests through a local socket, or an enterprise cloud gateway sign-in made with `/login`. That last one lacks Remote Control support and offers no variable to unset.